**Q: I'm brand new to this. My admin set up Claude Models on Google Cloud (Anthropic managed), and I've signed in and exported my project and workspace variables. What's the smallest Python script that gets an answer, and where do my credentials go?**

They don't go in the script. The `AnthropicGoogleCloud` client resolves your Google credentials itself. Save this as `first_reply.py`:

```python
from anthropic import AnthropicGoogleCloud

client = AnthropicGoogleCloud()

message = client.messages.create(
    model="claude-opus-5-5",
    max_tokens=1024,
    messages=[{
        "role": "user",
        "content": "Hello, Claude",
    }],
)
print(message)
```

Run `python first_reply.py` in the terminal where you set `ANTHROPIC_GOOGLE_CLOUD_PROJECT` and `ANTHROPIC_GOOGLE_CLOUD_WORKSPACE_ID`. The whole message object prints, and Claude's reply is in its `content`. The request is billed through Google Cloud Marketplace.